**File content or file metadata: choosing the Go method**

When you hold a file ID from Anthropic's beta Files API, decide whether you want the content or the metadata. Content is served at /v1/files/{file_id}/content, and the Anthropic Go SDK fetches it with `client.Beta.Files.Download`, giving you a plain `*http.Response`. Metadata is served at /v1/files/{file_id} and arrives typed as `*anthropic.BetaFileMetadata` from `client.Beta.Files.GetMetadata`. Each of these is a GET request.

```go
// downloadQuery: anthropic.BetaFileDownloadParams
resp, err := client.Beta.Files.Download(ctx, fileID, downloadQuery)

// metaQuery: anthropic.BetaFileGetMetadataParams
meta, err := client.Beta.Files.GetMetadata(ctx, fileID, metaQuery)
```